**Exit code 2 and the approved hash**

Exit code 2 is how the eval scaffold's runner in `/claude-api hillclimb` reports a harness mismatch. The runner hashes its harness (itself, nearby lockfiles and the files in `_state.json.harness_paths`) and compares the result with the hash most recently recorded through `--approve-harness`. When the two differ, the eval of the Claude-powered app does not proceed until the user has looked at the diff and said OK. Running `--approve-harness` is reserved for the user, so a round with nobody watching must never pass the flag to get past the block.